A GLib main loop is required for Zoom Meeting SDK for Linux callbacks to work, according to the Zoom plugin's Linux transcription bot guide. The guide prescribes it for the case where `onMeetingStatusChanged()` is never called after `Join()`. The bot includes `<glib.h>`, creates the loop and runs it, and the run call blocks until quit:

```cpp
#include <glib.h>

GMainLoop* loop = g_main_loop_new(NULL, FALSE);
g_main_loop_run(loop);  // Blocks until quit
```